Civic IQ can look up decision-maker contacts at a government agency, by name and job title. It is a Claude marketplace listing for companies that sell to US state and local government, and users reach its data by asking in plain language from inside Claude. One condition applies to the free plan: it includes contact lookups, but only a limited amount of them.